The README of the Claude Tag gateway sample lists minimum steps before production use: terminate TLS in front of the gateway, add rate limiting, ship the authorization log somewhere searchable, set the key age limit to suit your risk, pin the container base image by digest, consider hash-pinned dependency installs, and run your own security review. Dependencies are pinned exactly in `requirements.txt`, while `requirements.lock.txt` pins the full dependency tree with hashes:

```bash
pip install --require-hashes -r requirements.lock.txt
```